Why won't the result go into a `string` variable? The developer of a greenhouse monitoring tool asks this after fetching a file from Claude Platform by its ID in C# and trying to show the result directly in a text box.

In the Anthropic C# SDK, the Claude Files API call `client.Files.Download(fileId)` returns an `HttpResponse`, not the file's contents. The body takes a second step, and there are two ways to read it. `ReadAsString()` gives the body as text, which suits his text box. `ReadAsStream()` gives a `Stream`, which suits copying the bytes elsewhere or reading them piece by piece:

```csharp
AnthropicClient client = new();

using var download = await client.Files.Download("file_011CNha8iCJcU1wXNR6q4V8w");
await using Stream body = await download.ReadAsStream();
using var reader = new StreamReader(body);
Console.WriteLine(reader.ReadLine());
```

`client.Files` works with no beta header on SDK 12.41.0 or later.